**Wouldn't real `enum` types make the Anthropic Java SDK safer?**

*A closed set of values seems like the safest design to me. What would go wrong if the SDK had used one?*

The risk shows up when the API changes after your code ships. Forward compatibility means that an existing client keeps working as the API evolves, and Java `enum` classes don't provide that trivially. If the Claude API were updated to respond with a new enum value, an SDK built on plain enums could throw runtime exceptions. The Anthropic Java SDK avoids that by using open, enum-like classes such as `Model` and `AnthropicBeta`. Being open has a second use: you can construct them from any string through the `of(String)` factory method when your SDK version lacks a value.